**Check the headers before concluding that a profile is gone**

"Not found" while unlinking a Linked billing customer doesn't prove that the user profile ID is wrong. The same `404` comes back when the request lacks this header:

```
anthropic-beta: user-profiles-search-2026-08-30
```

A problem with the app identifier looks different: leaving out `oauth_app_id`, or sending a value that isn't shaped like a client ID (`clid_01ABcDeFgHiJkLmNoPqRsTuV` is a sample of the right shape), produces `400`. These responses come from `POST /v1/user_profiles/{id}/unlink` on the Claude API, part of Claude Platform OAuth, a Beta Service whose endpoints, parameters, and behavior can change.